**Can I stop people on my team from permanently approving connector actions in Cowork?**

*We're on a Claude Team plan and still see Chat and Cowork as separate options. I'd like members to confirm anything that changes data through a connector.*

That is already the default. On Team and Enterprise plans where Chat and Cowork appear separately, an owner controls this with **Allow "Always allow" for connector tools**, found in **Organization settings > Capabilities**. The setting decides whether members may skip per-task approval for connector tools that can make changes, and it is off unless someone turns it on. Two gaps matter: scheduled tasks fall outside it, and so do tasks on a member's computer in Automatically approve mode, where Claude works without asking about each step.